Priya runs a small design studio and wants Claude to work with a service her team uses online. A friend once set up something similar on his laptop, and she assumes she needs a program running on her own computer too.

She can use a remote MCP server instead. MCP stands for Model Context Protocol, and a remote MCP server works much like a local one, with one difference in where it lives: it is hosted on the internet rather than on her machine. The server exposes three kinds of things to Claude: tools, prompts and resources. Claude can use them to carry out tasks on Priya's behalf. To link one to Claude, she adds it as a Custom Connector in Claude's settings, using the URL that the server's developer or administrator provides.